A deprecation notice lands in Pieter's inbox in the middle of his retail company's holiday code freeze. His nightly script retires unused MCP tunnels through the Claude Admin API, and he cannot change it for weeks. He wonders whether it is already broken.

The script still works. Existing integrations that call the deprecated beta Archive Tunnel endpoint, `POST /v1/organizations/tunnels/{tunnel_id}/archive`, keep functioning during the migration window. They use the `org:manage_tunnels` scope and this header:

```
anthropic-beta: mcp-tunnels-2026-05-19
```

The allowance is temporary, because the endpoint will be removed after the window. Once the freeze lifts, Pieter should move to its successor, `/v1/tunnels` on the Claude API. That route pairs a different header, `mcp-tunnels-2026-06-22`, with a WIF token carrying the `workspace:manage_tunnels` scope.